**`name` and `mcp_server_name` in a tunneled Messages API request (Python)**

`name` labels a Model Context Protocol (MCP) server in `mcp_servers`, and `mcp_server_name` in an `mcp_toolset` tool repeats that label to refer to the server. With an MCP tunnel (research preview on Claude Platform), the Python SDK takes both lists in `client.beta.messages.create()`, alongside `betas`, `model`, `max_tokens` and `messages`. Here both fields are `echo`:

```python
client = anthropic.Anthropic()

response = client.beta.messages.create(
    model="claude-opus-5-6",
    max_tokens=1000,
    messages=[{"role": "user", "content": "Use the hello tool to greet tunnel."}],
    mcp_servers=[
        {
            "type": "url",
            "url": "https://echo.YOUR_TUNNEL_DOMAIN_HERE/mcp",
            "name": "echo",
        }
    ],
    tools=[{"type": "mcp_toolset", "mcp_server_name": "echo"}],
    betas=["mcp-client-2025-11-20"],
)
```